**Reviewing a PR that fires a self-clearing reminder after each tool call. We run Claude Sonnet 5.5 and Claude Haiku 5.5. Anything to flag?**

Flag the frequency. Claude Sonnet 5.5 can treat your own instructions and reminders as a prompt injection, and ignore them, when they come after every tool result. Don't send that model a turn-scoped reminder (a system message with `clear_at: "next_user_message"`, beta header `mid-conversation-system-clear-at-2026-08-21`) after each one.

Check also what the PR puts in system messages. After tool results, both Claude Sonnet 5.5 and Claude Haiku 5.5 can ignore a user's words in a system message as a prompt injection. Those words normally belong in the user message, as a text block after the last `tool_result`.